Three stages, taken in sequence, repair a Claude Enterprise MCP tunnel install that points at the wrong tunnel domain or ID. The value is edited first and left undeployed. Credentials for the right tunnel come second, unless the install qualifies to skip them. Deployment comes last. Research preview tunnels can use this sequence only from release 3.0.0 onward. The stored values come from the first run of the setup component, which can't check whether the domain is right.